A user of Claude Desktop or claude.ai may find that the app runs normally but an MCP App from a connector, or another interactive tool-result widget, never appears in the conversation. That pattern matches a network that blocks the domain serving those widgets: the rest of the app is unaffected and only the widgets are lost. The entry to check in the allowlist is `*.claudemcpcontent.com`, with the wildcard.